Marcus, a physiotherapist, wants an article on desk posture for his clinic's website. His earlier attempts rambled and ended without asking readers to do anything.

For a blog post, the draft-content skill in the marketing plugin of Anthropic's anthropics/knowledge-work-plugins repository sets out a structure. It calls for an engaging headline in 2-3 options, so Marcus can choose. The introduction opens with a hook, which may be a question, a statistic, a bold statement or a story. The body has 3-5 organized sections under descriptive subheadings, and each section carries supporting points, examples or data references. The conclusion has a clear call to action.

Search optimization is part of the same format. Claude is to suggest a primary keyword, include it in the headline and first paragraph, and use related keywords in subheadings. Marcus can begin with `/draft-content` followed by the content type and topic.